**What state should a plugin release job save between runs?**

*Our Claude Plugins API pipeline is stateless: upload, check the content scan, exit. When a new build's scan hasn't cleared, the next run starts from the upload again.*

Save the ID of the version that the build uploaded. A later run that is only checking again should skip the upload and start at the step **Check the new version's scan** with that ID. The plugin is pinned at this stage, so members keep the served version while you wait.

If you do need to upload something, make it the next build. A blocked build does not prevent later ones. Once you promote a later build, stop checking the blocked one.